**Q: I'm building an MCP server that should poke my running Claude Code session when something happens outside. What message do I send?**

You're describing a channel, an MCP server that pushes events into a Claude Code session. Channels are in research preview, and Team and Enterprise organizations must explicitly enable them.

The server emits a notification whose method is `notifications/claude/channel`. It accepts two params:

| Param | Type | Purpose |
| :- | :- | :- |
| `content` | `string` | The event body |
| `meta` | `Record<string, string>` | Optional key-value context |

Because `meta` maps strings to strings, write a numeric value as a string, for example `run_id: '1234'`. You can leave `meta` out when the body says everything. The server must also declare the `claude/channel` capability so that Claude Code registers a listener for these notifications.